**Advisor call timing on coding and agent tasks**

Claude's advisor tool (beta, type `advisor_20260301`) lets an executor model consult a stronger advisor model. On coding and agent tasks it produces higher intelligence at similar cost when it reduces total tool calls and conversation length. Two timings drive that improvement:

1. An early first call, once a few exploratory reads are in the transcript.
2. On difficult tasks, a final call, once file writes and test outputs are in the transcript.